**New to this: when my agent consults its advisor, how much does the advisor actually see? I'm trying to estimate token use.**

It receives the primary thread's conversation up to that moment. In Claude Managed Agents (beta), the advisor is a model that the session's primary thread can consult mid-turn, and the platform composes the consultation input; your agent doesn't send it. Because each consultation carries the conversation so far, its input size tracks how long the session has been going. A consultation near the start of a session is comparatively small, while one made late in a long session uses more input tokens. Account for that growth in your estimate, and price those tokens at the advisor model's rates. Advisor models aren't available on Amazon Bedrock.